Kwame is upgrading dependencies across a large Python codebase and spends more time approving Claude Code's prompts than reviewing the changes. He still wants a personal say over a few sensitive commands.

Auto mode is the Claude Code permission mode for this. In auto mode, a classifier model reviews actions instead of the user, so Claude Code runs most of them without asking. The classifier looks for scope escalation, untrusted infrastructure and prompt injection, and it blocks the actions it judges risky.

Kwame keeps control of the commands he cares about through explicit ask rules, which are rules telling Claude Code to ask him first. Even in auto mode, Claude Code still asks before any action that one of his explicit ask rules matches.